**Runbook entry: the probe called the run inconclusive**

*Scope.* `drop_block_probe.py` replays captured conversations against the Claude Messages API to measure preserved-thinking breaks, meaning replayed `thinking` blocks whose earlier conversation has changed. This entry covers a Claude Fable 5.1 replay in which `input_transformations` holds `thinking_mismatch_allowed` entries.

*What should have been sent.* Each probe request has the beta header and an explicit behavior:

```http
anthropic-beta: thinking-binding-controls-2026-08-01

"thinking": {"type": "adaptive", "block_binding": {"prefix_mismatch_behavior": "drop_block"}}
```

*Why the entries are suspicious.* The API never returns `thinking_mismatch_allowed` to a request that sets `prefix_mismatch_behavior`. The type belongs to requests that got no error, such as one to Claude Fable 5.1 with the field unset; there, each block after the edit is listed with the reason `prefix_binding_mismatch`. Since the probe always sets the field, it concludes that something removed the field en route. It treats the turn as not evaluated and the run as inconclusive.

*Cost consequence.* Those blocks reached the model unchanged and were billed. Had the field arrived, failing blocks would have come back as `thinking_dropped`: removed, and unbilled whatever the reason.

*Steps.*

1. Do not report the run as a measurement of `drop_block`.
2. Find what rewrites the `thinking` object between the probe and the API, and correct it.
3. Repeat the replay and confirm that the allowed entries are gone.

*Caution.* A missing "why:" line, which is possible with `--stream`, does not clear a turn. That line comes from the unpublished `anthropic-thinking-prefix-mismatch` header, and its absence means only that no diagnosis came back.